A nightly job at a tutoring marketplace needs to ask Anthropic which schools are still connected to the app. The developer writing it wonders which credential the job should present.

For checking a linked customer's status in Claude Platform OAuth (a beta), the job authenticates as the app's operator service account. Its access token comes from Workload Identity Federation, and the federation rule that issues it must have the `workspace:developer` scope. That scope is the default, so a rule whose scope was left alone already qualifies. The unlink endpoint takes the same service account and token.

For a status check, the token goes in the authorization header:

```bash
curl "https://api.anthropic.com/v1/user_profiles/uprof_01HV9Z?oauth_app_id=clid_01ABcDeFgHiJkLmNoPqRsTuV" \
  -H "authorization: Bearer $ANTHROPIC_AUTH_TOKEN" \
  -H "anthropic-version: 2026-10-21" \
  -H "anthropic-beta: user-profiles-search-2026-08-30"
```